**Catching the field nobody mapped**

Manufacturing systems usually carry customized fields, so a connector checked only against a vendor's sample payload has shown nothing about a given plant, in the view of Anthropic's Claude for Manufacturing plugin. Its test uses the customer's own records instead: they are retrieved, shown back, and followed by a question about whether anything the customer expected is absent. An omission that slipped through mapping unnoticed is meant to surface at that point. The procedure is Step 10, "Test against real data, and show it back," of the `custom-connector` skill.